**Why a bootstrap response can't change its own URL or sign-in settings**

Returning a new endpoint address, identity provider or request header in a bootstrap server's JSON response has no effect on how Claude Desktop fetches its configuration. The app disregards those settings when they arrive from the server, which is the organization-hosted HTTPS endpoint for per-user configuration. They belong on the device, either in an MDM profile or in the local configuration file. The keys concerned are `bootstrapUrl`, `bootstrapOidc`, `bootstrapHeaders` and the on/off switch `bootstrapEnabled`, each labeled MDM only.